**Exit conditions for a workflow event loop**

*Which events should break my loop, and which should I sit through?*

For workflow runs in Claude Managed Agents (beta), keep reading on a `session.status_idle` with `requires_action`, and on `end_turn` while any run is open. Stop on `end_turn` with no open runs, or on `session.status_terminated`. The stop reason is in `event.stop_reason.type`. In this Python loop, `stream` is the session's event stream and `open_runs` maps the runs created but not yet ended:

```python
for event in stream:
    match event.type:
        case "session.status_idle":
            match event.stop_reason.type:
                case "end_turn":
                    if not open_runs:
                        break
                case "requires_action":
                    pass
                case _:
                    print(f"Session idle: {event.stop_reason.type}")
                    break
        case "session.status_terminated":
            break
```

The fallback only prints and exits. Reasons such as `budget_reached`, `retries_exhausted` and `refusal` need your own handling.